"Can it just say the thing?" asks the product manager reviewing internal status reports that a project-tracking tool drafts with Claude Fable 5.1. The developer wants wording that names the problem precisely.

The instruction to use defines "mannered prose" and goes in a user message (preferred) or the system prompt. It describes the habit, gives examples, explains the harm and states the fix. These lines are excerpts from it:

```text
Mannered prose substitutes metaphor and flourish for direct statement. Instead of "this point still matters," they write "this point earns its keep."
It makes the reader work harder so the writer can perform. Metaphors drag in connotations the writer did not choose and cannot control.
When a literal phrase is available, use it.
```

So the complaint has two grounds: extra effort for readers and unintended connotations. If the developer prefers something shorter, the one-line form "Please remove all mannered prose." also tends to work with Claude Fable 5.1.